**When documentation lookups fail in Claude Code**

If the built-in claude-code-guide agent can't look up Claude Code documentation on a corporate network while everything else works, a blocked host is a cause to check. The same host also answers pre-approved WebFetch requests for documentation. Denying it in a proxy or firewall has no effect beyond those lookups. To permit them, add `code.claude.com` to the allowlist used for Claude Code.